Subtitle files are what a film festival's submission portal wants back from its agent. So far the developer has asked the agent to paste each file's contents into its final reply, then cut the text apart with regular expressions.

Claude Managed Agents has a direct route for this. Each run of a hosted agent is a session, and a session's artifacts land in the `/mnt/session/outputs/` directory. To find them from application code, the portal calls the SDK's `files.list` method and passes the session's ID as `scope_id`:

```
files.list({scope_id: session.id, ...})
```

Here `session` is the session that did the subtitling, and the `...` stands for the call's remaining arguments. The subtitle files belong in `/mnt/session/outputs/`, and the listing scoped to that session's ID is how the portal locates them. The reply-parsing code can be deleted.